Trimmed output, an unprompted handoff summary, or a proposal to start over in a new session can occasionally come from Claude Fable 5 once a session has grown very long. The first thing to check is whether the harness displays a count of remaining tokens to the model, since that display most often sets the behavior off. Removing explicit budget counts, where possible, is the better remedy. If they have to stay, telling the model that plenty of context remains and that it should keep working helps. This rare behavior is known as context-budget concern.